**Is the "no email" option only for approvals?**

*Claude Enterprise. Our chat bot tells members the outcome itself, good news or bad.*

It works for both outcomes. By default, Anthropic emails a member when their spend limit increase request is approved or denied. Pass `suppress_notification: true` on either Spend Limits API call to stop that email:

```text
POST /v1/organizations/spend_limit_increase_requests/{id}/approve
POST /v1/organizations/spend_limit_increase_requests/{id}/deny
```

A setup like yours, where the organization's own system notifies the member, is the kind of case the option is for. Include it on each call where the bot sends the message. Any approve or deny call without it triggers Anthropic's email. Both endpoints need an Enterprise Admin API key with `write:spend_limits`.